**The agentic loop in the Claude Agent SDK**

The agentic loop is the cycle that the Claude Agent SDK runs once tools are configured. In the Python agent-sdk-workshop guided demo, with `claude-sonnet-4-6`, it goes as follows:

1. The model sees the tools in its context.
2. It decides which to call and with what arguments.
3. The SDK executes them.
4. The results go back to the model.
5. The cycle repeats until the model has what it needs, and then it writes the answer.

The developer supplies the tools, and the SDK handles the orchestration.